**How did the rulebook-driven translation do against the from-scratch one in the code-migration-kit's toml dogfood run?**

It won most of the disputed points. The difference report in `examples/run1-toml` of Anthropic's code-migration-kit-with-claude-code repository is an artifact preserved from the kit's first dogfood run. It compared two TypeScript translations of `encoder.py` from toml 0.10.2: Translation A, written by following the migration rulebook, and Translation B, a scratch baseline. The report scored 14 material differences between them. The tally was rulebook right 9, native right 2, both defensible 2 and both wrong 1. "Rulebook right" meant that A's rulebook-derived answer won, and "native right" meant that B's independent answer won.